After forty turns, the transcript of a code-review bot on Claude Fable 5.1 holds many old one-turn reminders. Its maintainer writes a cleanup pass that deletes the expired ones to save tokens and refreshes the file count mentioned in the rest. The reminders look like this, sent with the Claude API beta `mid-conversation-system-clear-at-2026-08-21`:

```json
{"role": "system", "clear_at": "next_user_message", "content": "12 files remain unreviewed."}
```

The cleanup should be removed. Once cleared, a turn-scoped system message renders nothing and costs no input tokens, so deleting it saves none. It is still part of the record that preserved thinking checks each `thinking` block against on Claude Fable 5.1. Deleting a sent copy, rewording it, or rebuilding it from current state is an edit, and it invalidates the thinking that follows. Every earlier copy stays in position byte for byte, and the new file count goes out as a newly appended reminder.